Each morning, a nightly code-migration service produces a report on the Claude Managed Agents sessions that ran overnight. The report job was not connected while the agents worked, so the developer pages through each session's event history just to find its totals. The team also wants to see which thread in a multiagent session was the expensive one.

Both needs are met by `usage` fields. The session object's `usage` field holds the same cumulative totals that the `session.usage` event reports, so the report can read them from the session object without searching through events.

For the breakdown, every thread has its own `usage`, which carries that thread's `list_cost` and `active_seconds`. Those values suit a comparison between threads. The report's headline total should still come from the session object, because per-thread costs do not sum to the session total and the session figure is authoritative.